**Agent view in Claude Code**

Agent view is a single Claude Code screen for dispatching and managing all of your background sessions, meaning conversations that keep running with no terminal attached. It shows what's running, what needs your input, and what's done. Open it from your shell:

```bash
claude agents
```

The feature is in research preview, so its interface and keyboard shortcuts may change as it evolves.